**Get Slack Channel (Claude Tag API, beta)**

```
GET /v1/organizations/claude_tag/slack_channels/{id}
```

Get Slack Channel returns one Slack channel and its Claude Tag settings. By default, `settings` shows only what the channel stores for itself, so a null value means the channel does not set that setting and inherits it. Adding `include_inherited=true` switches `settings` to the values that apply after the settings levels above the channel are considered. In that mode, a settings level that could not be read makes the request fail with 503.